**Q: What's the smallest hookify rule I can write, and how does it change if I need to check two things at once?**

The writing-hookify-rules skill of the hookify plugin (anthropics/claude-plugins-official) shows a minimum viable rule: a markdown file whose YAML frontmatter holds `name`, `enabled: true`, `event` and `pattern`, followed by the warning message.

```markdown
---
name: my-rule
enabled: true
event: bash
pattern: dangerous_command
---

Warning message here
```

For several checks, replace the top-level `pattern` with a `conditions` list. Each item has a `field` to inspect, an `operator` that says how to match, and its own `pattern`. All conditions must match for the rule to trigger.

```markdown
---
name: my-rule
enabled: true
event: file
conditions:
  - field: file_path
    operator: regex_match
    pattern: \.ts$
  - field: new_text
    operator: contains
    pattern: any
---

Warning message
```